**How did the etoro Edge build unfold? I'm curious who did what, and when.**

Agents went first. etoro Edge is etoro's desktop workspace for active traders, and CEO Yoni Assia explained how it began: "We ran a process where agents built the whole skeleton of the app autonomously for one week, before we (aided by our agents) took over and refined it." From there, three engineers and Claude carried Edge through thousands of commits, from May to its July launch. Anthropic's case study on etoro's 2026 work also reported that Edge usage had grown every month since launch.